Four jobs in agentic development on AWS are each matched with a supporting tool, beyond Claude and Amazon Bedrock themselves. Building custom financial services agents falls to Anthropic's Financial Analysis Solution (FAS), and giving agents secure access to data and tools falls to the Model Context Protocol (MCP). Building and running agents with minimal code is assigned to the Strands Agents SDK, while deploying and operating them at scale is assigned to Amazon Bedrock AgentCore. This set of four is laid out in Anthropic's financial services guide to building autonomous AI agents.